Keeping users informed through a long turn means they hear something before the first tool call and again as the work continues. Neither is guaranteed by default on Claude Fable 5.2. Its first tool call might arrive with no statement of intent, and lengthy sequences of calls sometimes pass with few progress updates. Put both requests in the prompt: ask Claude Fable 5.2 to begin with an opening line about what it will do, and to give updates regularly.